**Worked example: a docs site built with the Redocly plugin for Claude**

Suppose a developer has a repository that holds an OpenAPI description and no documentation. The four requests below show which skill of the Redocly plugin matches each stage.

1. *"Set up Redocly in this repository and create a docs site."* This matches the `redocly` skill, which sets up, writes, previews and publishes documentation with Redocly. Had the repository already been a Redocly project, the skill would still fit, because it works on existing projects too.

2. *"Add the API reference and put it in the sidebar."* Adding or changing API reference docs in a Redocly project belongs to `redocly-api-docs`. That skill covers rendering the description, its URL, its place in the sidebar or navbar, and code samples. Besides OpenAPI, it handles AsyncAPI, GraphQL and SOAP (WSDL) descriptions.

3. *"Write a getting-started page and rename the old introduction."* Content work in a Redocly project is the subject of `redocly-authoring`. It deals with adding, moving or renaming pages, choosing file names and URLs, links and images, page titles and front matter, and Markdoc tags.

4. *"Commit these Markdown edits."* Whether another skill applies here depends on the project's `redocly.yaml` file. If it has a recheck block, or a `recheck/*` preset in `extends`, then `recheck-lint` applies to the Markdown written or edited in step 3, and it tells Claude to run `redocly recheck` on the touched files before committing them. If the file has neither, the condition for that skill is not met.